A platform team reviewing its catalog may ask which Skills its Claude API calls included last month. The answer has to come from the team's own code, which should log the Agent Skills attached to each request it sends. This practice is application-level logging. It is needed because the Skills API, which handles uploading and versioning of these packaged instructions, offers no usage analytics at present.